How does the back end respond to the sign-in click once `auth.claude.com` has returned a `request_uri`? It sends a 302 redirect. Since `scope`, `state`, `nonce` and the code challenge were already pushed by the server, the query needs nothing beyond the client ID and that reference. In Python:

```python
query = urlencode({"client_id": CLIENT_ID, "request_uri": par["request_uri"]})
```

Here `par` holds the result of the pushed authorization request. Append the query to `https://auth.claude.com/oauth/authorize`, the authorization address of Sign in with Claude, a beta service.